An organization that wants to read or change its Claude Code managed settings programmatically has four things to work with: the mode, the order of its RBAC Groups, each RBAC Group's own settings, and the default settings. On the Claude platform, the endpoints for all four begin with `/v1/organizations/claude_code/managed_settings`. Together they make up the Claude Code Managed Settings API, which belongs to the organization APIs and is in beta.